Enforcement of Inference hooks has a latency cost equal to the round trip to your AI security server, the HTTPS service that Anthropic calls for an allow or deny verdict. The cost lands on every governed request in the organization, not on a sample of them. Two practices follow for this Claude Enterprise-only feature: make the verdict quick to return, and run a load test against the server ahead of any rollout to a large organization.